Tasks often carry more context than Claude's workplace memory holds, so that context is copied back into memory. A deadline in a task goes into the project file. A link goes into a project or people file. A phrase like "launch done" changes the project status and demotes the item from CLAUDE.md, and a relationship between two people gets cross-referenced. Anthropic's productivity plugin, in the GitHub repository anthropics/knowledge-work-plugins, calls this the enrichment step of its `update` skill.